**Letter to a new colleague writing eval cases for a Claude app**

Dear Tomasz,

You asked why our evals, the suites that run the Claude app over test inputs and grade the results, look so unlike one another. Our app has a ticket classifier, a thread summarizer and an agent loop, among other features, and an app like that can easily contain ten things worth measuring. The inputs and grading that suit a classifier do not suit an agent, so we evaluate each flow by itself.

When you take on a flow, begin by finding out what a single request carries apart from the user's text. Are files or images attached? Does user metadata or a profile come along? Is there summarized memory of prior conversations? Does an agent get a container image or workspace to run in? The answers define what an input is for that eval.

Please resist inventing a shared template for cases. What matters is that each one carries whatever the entry point (the function, endpoint or script that produces the output) consumes. Our classifier cases are plain prompt strings. Elsewhere a case might pair a prompt with a PDF, a user profile or a conversation prefix, or point to a docker image for an agentic environment.

A caution for multi-turn flows: a reply can read well in isolation while building on a mistake from an earlier turn. Scoring turns one at a time would call that reply good although the conversation went wrong. Grade the conversation outcome unless whoever requested the eval explicitly wants per-turn scores.

Best,
Hana